The second copy of the sign-in is a duplicate that Claude for M365 writes to storage Office provides for the add-in, where such storage exists. The add-in reads it back when the browser copy is missing. No second copy is made for a Claude account sign-in to an organization that manages the add-in from the Enterprise Admin Console. That sign-in is kept only in local storage, so members can be asked to log in again in another Office app.